**What can I set for AI opt-outs, output ownership and regulation when configuring the commercial-legal plugin?**

These are the last three of the seven AI/ML training rights dimensions in the cold-start interview, which sets up the commercial-legal plugin in Anthropic's claude-for-legal repository. On opt-out scope and durability, you can require an opt-out that covers all AI uses and survives renewals and terms-of-service updates, accept any opt-out, or not require one. On output ownership, the choices are to require that the customer owns outputs, accept vendor retention of outputs as training examples, or not care. For the downstream regulatory chain, you can require the vendor to surface EU AI Act, FTC §5 and state AI law exposure, or leave that unrequired.